**Error handling in a TypeScript `tool()` handler that calls `fetch`**

The `tool()` helper in the TypeScript Claude Agent SDK defines a custom tool for Claude to call. This `fetch_data` handler tests `!response.ok` and returns the status as an `API error` message. Its `try/catch` covers network errors and invalid JSON. Both failure results set `isError: true`, which marks the call as failed.

```typescript
import { tool } from "@anthropic-ai/claude-agent-sdk";
import { z } from "zod";

tool(
  "fetch_data",
  "Fetch data from an API",
  { endpoint: z.string().url().describe("API endpoint URL") },
  async (args) => {
    try {
      const response = await fetch(args.endpoint);
      if (!response.ok) {
        return {
          content: [{ type: "text", text: `API error: ${response.status} ${response.statusText}` }],
          isError: true
        };
      }
      const data = await response.json();
      return { content: [{ type: "text", text: JSON.stringify(data, null, 2) }] };
    } catch (error) {
      return {
        content: [
          {
            type: "text",
            text: `Failed to fetch data: ${error instanceof Error ? error.message : String(error)}`
          }
        ],
        isError: true
      };
    }
  }
);
```